**Serving a Mantle model the gateway doesn't recognize**

When your AWS account has a model on Amazon Bedrock's Mantle endpoint whose ID is unknown to the Claude apps gateway, two edits in `gateway.yaml` are needed. The Mantle upstream forwards only what its `models` field lists, so the `id` you choose has to appear there. That `id` comes from a new entry that pairs the `mantle` upstream's name with the Mantle model ID in its `upstream_model` map, and the entry belongs in the top-level `models:` block.